# How to rewind files from the Claude Code command line

File checkpointing records changes made through the Write, Edit, and NotebookEdit tools, and a rewind restores those files to an earlier checkpoint. You can trigger the rewind non-interactively with `claude -p` and the `--rewind-files` flag, without writing Claude Agent SDK code for that step.

**1. Collect two identifiers.** You need the checkpoint UUID, which is the UUID of the user message that started the turn, and the ID of the session in which it was recorded. Checkpoints are tied to the session that created them, so the two values have to come from the same session.

**2. Run the command with the environment variable set.**

```bash
CLAUDE_CODE_ENABLE_SDK_FILE_CHECKPOINTING=true claude -p --resume <session-id> --rewind-files <checkpoint-uuid>
```

**3. If you see "File rewinding is not enabled", check the variable.** That error appears whenever a non-interactive rewind is attempted without checkpointing turned on. Running bare `claude -p` with `--rewind-files` is one such case. An Agent SDK session whose options don't enable checkpointing, resumed sessions included, is the other.

The variable has to be written out on the command line because the bare CLI never sets `CLAUDE_CODE_ENABLE_SDK_FILE_CHECKPOINTING` by itself. The Agent SDK sets it internally, and only when the session doing the rewind has `enable_file_checkpointing` (Python) or `enableFileCheckpointing` (TypeScript) enabled.